Secrets and agent configuration travel separately in Claude Managed Agents (beta). An agent lists an MCP (Model Context Protocol) server by name and URL only, and the token for that server arrives when a session starts. The container that carries the token is called a vault.

In PHP the order matters, because each call needs the vault's ID. First, `$client->beta->vaults->create` returns the vault. Second, `$client->beta->vaults->credentials->create` stores a credential under `vaultID: $vault->id`. Third, `$client->beta->sessions->create` receives `vaultIDs: [$vault->id]`, which connects the stored credential to the session.